**Recognizing a Claude Tag Bundle credential object**

A JSON object with `"type": "bundle_credential"` and the ID `apc_01SvpyRQK3nN6eH9uhRA7n1q`, prefixed `apc_`, is Anthropic's sample of a credential held by a Claude Tag Bundle. Hosts and paths are arrays in it: `allowed_hosts` is `["api.example.com"]` and `path_prefixes` is `["/api/v1/"]`. The sample also has `"read_only": false` and `"last_used_at": null`. These values come from the example 200 response of List Bundle Credentials, a beta endpoint of the Claude API.